**Anthropic PHP SDK 1.0.0**

Version 1.0.0 of the Anthropic PHP SDK is the first release to use Claude API version `2026-10-21`. The SDK sends requests under the API version that was current when its major version came out, so this pairing follows from the release of major version 1. Releases of `anthropic-ai/sdk` earlier than 1.0.0 do not use `2026-10-21`.